No `budget_tokens` value goes with adaptive thinking in the Claude Messages API. That parameter sets a fixed thinking budget, and adaptive thinking has none: Claude determines per request whether to think and for how long. The setting needs only a type:

```python
thinking={"type": "adaptive"}
```

This is the argument as passed to `client.messages.create` in the Python SDK. Code that still sets `budget_tokens` should be moved by following the extended thinking migration guidance.